**An early page with no grader or model chosen**

At the start of eval work with the `claude-api` skill, a custom page may be built before a grader or model is in place. Those items are simply left off, since flow, cases x reps, grader and model are shown only as far as they exist. Build time and a single plain sentence describing the page's content are still given. Once scores arrive, each is explained by what it measures and by which direction counts as better. All of this belongs in the page header.